**Fields on the AWS SigV4 credential form**

The **AWS SigV4** credential type on a Claude Tag custom connector, used for AWS service APIs, asks for these values:

* **Access key ID**: the IAM user or role access key, for example `AKIAIOSFODNN7EXAMPLE`
* **Secret access key**: the secret that matches that key
* **Session token**: optional, and needed only for temporary credentials from AWS STS
* **Allowed websites**: the AWS service endpoint host, such as `s3.us-east-1.amazonaws.com` or `lambda.us-east-1.amazonaws.com`